`followSession` stands for the event loop that a developer writes to run beside the Claude Managed Agents session tool runner in TypeScript; it is not an SDK function. When it returns, `runner.abort()` stops the runner, so it must reconnect until the turn is over. It passes an `AbortController` signal to its requests. `runTests` is a `betaZodTool` definition.

```typescript
const runner = client.beta.sessions.events.toolRunner(session.id, { tools: [runTests], maxIdleMs: 0 });
async function runTools() {
  for await (const call of runner) if (call.isError) console.error(`${call.name} failed`);
}
const stop = new AbortController();
try {
  await Promise.all([runTools(), followSession(stop.signal).finally(() => runner.abort())]);
} finally {
  stop.abort();
}
```